**How to Start a Donation with Fundraise Up for Donors**

These steps follow the flow that the Claude marketplace listing describes for Fundraise Up for Donors, a plugin that lets an AI assistant reach nonprofits on the Fundraise Up platform.

**Step 1: Read the warning.** The listing tells users to use plugins only from developers they trust. Which tools a developer makes available is outside Anthropic's control, and Anthropic "cannot verify that they will work as intended or that they won’t change."

**Step 2: Add the plugin.** Use the "Add to Claude" link on the listing.

**Step 3: Say what you want to support.** You have two options. Give the name of an organization if you have one in mind, or describe a cause if you don't.

**Step 4: Let the assistant find the nonprofit.** Working from your name or description, the assistant locates the nonprofit.

**Step 5: Look at the campaigns.** The assistant lists the nonprofit's active campaigns.

**Step 6: Have the assistant initiate the donation.** The assistant starts the gift through the nonprofit's own Fundraise Up checkout.

The work divides simply: you supply the organization or the cause, and the assistant handles finding the nonprofit, listing its active campaigns and initiating the donation.